An old shell profile on a climbing gym's scheduling server exports `ANTHROPIC_WORKSPACE_ID`. The developer moving the gym's class-description script to Google Cloud plans to put the new workspace ID in that same variable.

That is the wrong place when the `ant` CLI calls Claude Models on Google Cloud (Anthropic managed). The CLI still sends the value of `ANTHROPIC_WORKSPACE_ID` or `--workspace-id` as an `anthropic-workspace-id` header, and requests to this platform must not carry that header. The workspace ID is part of the URL here.

Leave both the variable and the flag unset, and set the workspace with `ANTHROPIC_GOOGLE_CLOUD_WORKSPACE_ID` or the `--google-cloud-workspace-id` flag:

```bash
unset ANTHROPIC_WORKSPACE_ID
export ANTHROPIC_GOOGLE_CLOUD_WORKSPACE_ID="<workspace ID>"
```

Any `--workspace-id` argument already written into the script should be removed as well.